Two skills for machine failures (breakdown-diagnosis and breakdown-to-next-report), two for reaching and combining plant data (custom-connector and data-consolidate), one for reading customer requests for quotation (customer-inquiry-intake) and one for the morning report (daily-production-report) appear together in a single plugin. All six are listed as included in Claude for Manufacturing on the claude.com plugin marketplace.